**I figured that switching off projects in Claude Desktop on 3P would halt all the work inside them, including the scheduled stuff. Some of it still seems to be running. Why?**

The managed-configuration key `projectsEnabled` hides projects when it is off, but it doesn't stop their work. A task that is open in a project keeps working. A scheduled task in a project keeps running too, even if the project was paused.

What does stop is input to one chat: on the user's own computer, the chat that starts a project's tasks takes no messages.

To stop all scheduled tasks, turn off the separate key `scheduledTasksEnabled`.